**What decides the reach of a custom app's token**

Whatever permissions you set on your own GitHub App define the full reach of the token it produces, since nothing is added beyond them. For that reason the app's configuration matters: Contents, Issues and Pull Requests all need read/write access. Both points are stated as important notes for anyone running the Claude Code Action (`anthropics/claude-code-action@v1`) with a custom GitHub App in place of the official Claude app.